**Our notes say only cloud sessions forward unknown slash commands to Claude. Is that still accurate?**

Your notes describe an older release of Claude Code. The handling of a `/` name that matches no command changed in two steps. Before v2.1.273, cloud sessions and cloud scheduled tasks also answered `Unknown command`. Before v2.1.274, those two were the only sessions that sent an unmatched name on to Claude as a normal message.

From v2.1.274, `Unknown command` appears only in interactive terminal sessions. Other sessions, including `-p` runs, Agent SDK applications, the Desktop app's Code tab, and the VS Code extension's chat panel, forward the prompt with a note that the command didn't run. A built-in command that can't run there is still reported as unavailable.